The custom tool called `Workflow` is how the main agent delegates work in Anthropic's orchestration mode example, a Python SDK program for the Claude API running `claude-opus-5-6`. Its description says it splits a large task into independent subtasks, runs them as parallel agents and then collects their results. The input is a single required property, `subtasks`, an array of prompt strings. Each call can start many subagent conversations, so token usage multiplies.

```python
"input_schema": {
    "type": "object",
    "properties": {
        "subtasks": {
            "type": "array",
            "items": {"type": "string"},
            "description": "Independent subtask prompts to run as parallel agents",
        }
    },
    "required": ["subtasks"],
},
```